**Matching the filling method to the PDF form**

When a PDF form is simple and its fields are well labeled, the user can be prompted to supply the values directly. When the form is complex, has unnamed fields, or asks for things Claude already knows from context, Claude can take on the inspecting and filling. These two paths are called "user-driven" and "AI-assisted" respectively, and both are set out in the `/pdf-viewer:fill-form` command of the PDF Viewer plugin in anthropics/knowledge-work-plugins.